**Product Management plugin (anthropics/knowledge-work-plugins)**

The Product Management plugin is one of Anthropic's own plugins, kept in the `product-management` folder of the anthropics/knowledge-work-plugins GitHub repository. It was designed primarily for Cowork, Anthropic's agentic desktop application, and it also works in Claude Code. Its scope is the full product management (PM) workflow, which its README breaks into six activities: writing feature specs, managing roadmaps, communicating with stakeholders, synthesizing user research, analyzing competitors, and tracking product metrics.